Between 84% and 98% of a research team's input tokens landed on the inexpensive model's bill when a frontier planner handed all web reading to cheap worker threads. That range came from the authors' own runs of a Managed Agents example, which predated its switch to the `multiagent_20261001` type. The design that produced it is the orchestrator pattern, described in a Claude Cookbook notebook dated July 2, 2026.